# Review: onboarding notes on MCP group charters

A contributor drafted these notes on SEP-2149 (MCP Group Governance and Charter Template, created 2025-01-15, Final), which required existing Model Context Protocol Working Groups (WGs) and Interest Groups (IGs) to write a charter describing their mission, scope, leadership and work.

```
1. Rules and template share one page.
2. Groups added their charter text to the template page.
3. Core Maintainers wrote the charters.
4. Only WG charters needed approval.
5. The deadline was advisory.
```

**Line 1.** The reference implementation used two pages. The governance rules (Part 1) are in `docs/community/working-interest-groups.mdx`, published on modelcontextprotocol.io as the Working and Interest Groups page. The charter template (Part 2) is in `docs/community/charter-template.mdx`, and the rules page links to it. Both were registered in `docs/docs.json` under Community → Governance.

**Line 2.** The template is meant to be copied. Each existing group had to create its own file at `docs/community/<name>/charter.mdx` within 8 weeks of acceptance.

**Lines 3 and 4.** Drafting was the responsibility of WG Leads and IG Facilitators. Core Maintainers reviewed and approved the results, and their review covered both group types.

**Line 5.** Missing the deadline had a stated consequence: a group with no charter after 8 weeks would be considered inactive and subject to retirement.

Corrected notes:

```
1. Rules:    docs/community/working-interest-groups.mdx
2. Template: docs/community/charter-template.mdx
3. Charter:  docs/community/<name>/charter.mdx
4. Leads/Facilitators drafted; Core Maintainers approved WG and IG charters.
5. No charter within 8 weeks of acceptance: inactive, subject to retirement.
```

The notes should also say that a Final SEP is a historical record and omits later changes.